Reactivating a Claude for Government organization whose billing account has been retired requires a prior step from Anthropic, which has to assign the organization a new billing account. A tenant administrator who wants to see where a deactivated organization stands can find it, together with its reactivation status, on the **Readiness** page in the tenant admin portal.